A novelist named Ines is budgeting for the year and wants to decide whether she pays for Claude in small regular amounts or once for a longer stretch.

The Claude Pro plan, Anthropic's paid plan for individual consumers, offers both: billing can be monthly or annual. Ines makes the choice while signing up. From Settings > Billing she clicks "Upgrade plan", clicks "Get Pro plan" on the upgrade page at claude.ai/upgrade, and is then asked to choose between the monthly and annual billing periods before entering payment information and clicking "Subscribe". The period she selects also sets when the subscription renews, since Pro renews automatically by default at the end of each month or year.